**Test a Telemetry Destination (Claude API)**

Test a Telemetry Destination sends one test span, named `anthropic.test`, to an OpenTelemetry destination registered for the organization, using the destination's registered headers. The span is sent once, with no retries, and the endpoint reports how the destination answered. Wait 10 seconds between tests of the same destination: a request that arrives sooner may be answered with status 429.

```
POST /v1/organizations/telemetry_destinations/{destination_id}/test
```